**Q: My Claude Code formatter hook skipped a file that Claude rewrote with a shell command. Shouldn't it catch every change?**

No, not with an `Edit|Write` matcher. A `PostToolUse` hook runs after a tool call, and its matcher selects which tools count. `Edit|Write` selects only the file-editing tools, so a file rewritten by a `Bash` command doesn't trigger your formatter.

For a specific file that must be reformatted however it changes, use a `FileChanged` hook instead. That includes the case where a `Bash` command rewrites the file. The `PostToolUse` approach still fits the general job of formatting every file that Claude changes through `Edit` or `Write`.